Two teammates on a real-estate listing bot disagree during code review. Their C# service asks Claude to clear old tool calls from long conversations, and one of them copied `compact-2026-01-12` into `Betas` from another project that also shrinks its context.

That flag is the wrong one. On Claude Platform, context editing and compaction are separate features, each with its own edit type and beta flag in the Anthropic C# SDK. Context editing with `BetaClearToolUses20250919Edit` needs `context-management-2025-06-27`. The flag `compact-2026-01-12` belongs to compaction, which uses `BetaCompact20260112Edit`.

Since the listing bot clears tool uses, its request on `client.Beta.Messages.Create` should contain:

```csharp
Betas = ["context-management-2025-06-27"],
ContextManagement = new BetaContextManagementConfig
{
    Edits = [new BetaClearToolUses20250919Edit()]
},
```

The edit's `Trigger`, `Keep` and `ClearAtLeast` settings are optional and are omitted here.